Someone building a dashboard for a dental supply reseller wants a finished page to copy instead of assembling pieces by hand.

Anthropic's small-business plugin supplies one. In its `shared` directory, `reference/artifact-example.html` is a complete working page that uses every component of the house style described in `artifact-style.md`, and it is meant for copying structure from directly.

One caveat applies. The example is a standalone file with a full doctype/head/body skeleton so that it opens in a browser. Some publishing surfaces wrap content in their own document skeleton, and the Artifact tool is one of them. When publishing through such a surface, the builder copies only the styles and the body content, and never the doctype, html, head or body tags themselves. The reseller's dashboard takes the example's CSS and the markup inside its body, and the Artifact tool provides the outer document.